**I've always used `stty size` to get terminal dimensions in shell scripts, but it's failing inside my Claude Code status line script. What should I use?**

Read the environment variables that Claude Code passes in. For a status line script, the command that draws the bar at the bottom of Claude Code, the terminal width is in `COLUMNS` and the height is in `LINES`. Claude Code updates both each time it runs the script.

Calls that ask the terminal directly, `stty size` among them, can fail because your script isn't connected to the terminal. In Bash, the values are available as ordinary variables:

```bash
echo "${COLUMNS} columns, ${LINES} lines"
```